**Ordinary code logic between one tool call and the next**

Deciding what to do with a tool's result can be handled by a script's normal control flow in place of a fresh round of reasoning by Claude. On the Claude API, Claude can write one script containing several tool calls. The code execution container runs it, halts whenever a tool is invoked, and hands the result to the code once the call has executed. The server-side feature that works this way is called programmatic tool calling.